An esports league wants a live viewer where moderators watch its tournament-helper agent converse, including side threads. The developer expects to need several permissions, but on Claude Platform on AWS a single IAM action suffices. `GetSession` authorizes reading a session's metadata, its conversation history through `GET /v1/sessions/{id}/events` and `GET /v1/sessions/{id}/events/stream`, its resources, and its session threads together with each thread's events and stream. The developer can grant `aws-external-anthropic:GetSession` directly or rely on a managed policy. `AnthropicReadOnlyAccess`, `AnthropicInferenceAccess` and `AnthropicLimitedAccess` include it through their `Get*` wildcards, while `AnthropicSelfHostedEnvironmentAccess` grants it explicitly. Any principal holding one of these four policies can read conversation history.